**Q: My PR upgrading `anthropic` to 1.x got held up because our supply-chain scanner flagged `httpx2` as a possible typosquat of `httpx`. Did I install something shady?**

No, `httpx2` is legitimate. It is the HTTP dependency of the `anthropic` Python SDK 1.x itself. The package is the maintained fork of `httpx` by its original author, it is published by Pydantic at `github.com/pydantic/httpx2`, and its version line is 2.x.

The alert is predictable: a typosquat is a package named to resemble a popular one, and both reviewers and scanners flag unfamiliar names on that suspicion. A single provenance line in the PR description gives them what they need, for example: "`httpx2` is the Anthropic SDK's own HTTP dependency, the maintained `httpx` fork by its original author, published by Pydantic, version 2.x."